# Code Review: Plaintext `requestState` on an MCP Server

**Change under review.** An MCP (Model Context Protocol) server implements proposal SEP-2322, Multi Round-Trip Requests (created 2026-02-03, status Final; the current specification governs later changes). It carries a user's earlier answer between retries in `requestState`, the string that a client echoes back. On retry it decodes the string and uses the login without checks.

```json
{
  "jsonrpc": "2.0",
  "id": 2,
  "result": {
    "resultType": "input_required",
    "requestState": "{\"github_login\":\"octocat\"}"
  }
}
```

**Comment 1: the format is allowed.** The field is opaque and has meaning only for the server, so plain JSON is a valid choice, as are base64-encoded JSON, an encrypted JWT and serialized binary.

**Comment 2 (blocking): validation is missing.** The state passes through the client, which SEP-2322 treats as an untrusted intermediary. A server MUST always validate `requestState` on any request that contains it. Because this state is plaintext, the decoded values MUST be handled as untrusted input and checked the way any other client-supplied data would be.

**Comment 3 (blocking): nothing ties the state to a user.** A login name is specific to the original user. An authenticated attacker could resend state that was issued to someone else, which the proposal describes as a replay or hijacking attack. For user-specific data the server MUST cryptographically bind it to the original user and MUST verify that the submitted `requestState` belongs to the currently authenticated user.

**Comment 4: decide whether tampering matters.** If it does, the server SHOULD encrypt the field to secure both confidentiality and integrity. The algorithm is the implementer's choice, and AES-GCM or a signed JWT are the examples the proposal gives.